An engineer ports a helpdesk bot from the Claude API to Microsoft Foundry. The old code handled throttling by stripping one parameter from the request and sending it again at normal pace. On Foundry, the requests have no such parameter to strip.

That parameter was `speed: "fast"`, which turns on Claude's fast mode in the Messages API. On Claude in Microsoft Foundry, the deployment sets the speed instead. Fast mode has its own model IDs ending in `-fast`, and requests leave out `speed`. Falling back to standard speed therefore means retrying on a deployment of the standard model. For Claude Opus 5.5, the bot sends requests to a `claude-opus-5-5-fast` deployment, catches the rate limit error, and resends to a `claude-opus-5-5` deployment. Setting the Python SDK's `max_retries` to `0` on the first attempt makes the rate limit error surface immediately.